`analytics-usage-cost-2026-08-24` is the beta header that requests to Anthropic's Usage and Cost Analytics API carry. That API launched in beta on October 29, 2026, and reports token usage and cost for both Claude Console organizations and Claude Enterprise organizations. On the day it arrived, the older Usage and Cost API became a legacy API. The legacy label did not end support for it, and a guide titled "Migrate from the Usage and Cost API" covered moving an existing integration.